Confirming forward proxy use on a Helm install of the Claude Enterprise MCP tunnel stack means checking every gateway pod, and only after the rollout has finished. First, `kubectl -n mcp-tunnel get pods -l app.kubernetes.io/component=gateway` must show that the old pods are gone (swap in your install name if it isn't `mcp-tunnel`). Each pod named in that output then gets the `doctor` check in its `tunnel-client` container:

```bash
kubectl -n mcp-tunnel exec <pod> -c tunnel-client -- \
  /tunnel-client doctor --config /etc/tunnel-client/config/tunnel-client-config.yaml
```